A photo archive generates alt text through the Claude API. After one pass over four reasoning depths, the shallowest is clearly worse, the deepest clearly overpriced, and the middle two sit one image and a few cents apart. The developer considers either picking the nominal leader or rerunning everything ten times.

Neither fits. That pass was a single run of an effort sweep, which replays one sample at each `output_config.effort` level on a model that exposes an effort parameter. On single runs, differences of a task or two of pass rate, or cents of mean cost, are within noise.

The remedy is repeat trials at the settings still in contention, here the middle two only. She estimates what the extra trials will bill and presents that figure with the proposal. The repeats keep the same model, byte-identical requests apart from effort, and a separate session per level.